The page 1 header in the earnings-analysis skill's earnings update template (Anthropic's anthropics/financial-services repository) identifies the company, ticker, quarter, year and current date. It then states the rating with its action (maintain, raise or lower), the share price as of a stated date, and the price target, written old → new if changed or marked as maintained.

```
[COMPANY NAME] ([TICKER])
[QUARTER] [YEAR] EARNINGS UPDATE

[Current Date]

Rating: [MAINTAIN/RAISE/LOWER] [RATING]
Price (as of [date]): $XX.XX
Price Target: [OLD → NEW if changed, or MAINTAIN $XXX]
```